**Using AWS credentials instead of an Anthropic API key to update a deployment**

When a Managed Agents deployment is updated through Claude Platform on AWS, the credentials are an AWS access key ID and secret access key. The example request has no `Authorization: Bearer $ANTHROPIC_API_KEY` header. Instead, curl receives the key pair through `--user` and signs the request for a given region:

```bash
--user "$AWS_ACCESS_KEY_ID:$AWS_SECRET_ACCESS_KEY" \
--aws-sigv4 "aws:amz:$AWS_REGION:aws-external-anthropic"
```

The signing scheme selected by that second option is AWS SigV4, and it is how the beta Update Deployment endpoint, `POST /v1/deployments/{deployment_id}`, authenticates callers on this platform.